**Questions and Answers: Configuration, Client Separation and Guardrails in the Commercial Counsel Plugin**

These answers concern the Commercial Counsel plugin (`commercial-legal`) in Anthropic's claude-for-legal repository, which supports commercial contracts work.

**Where does the plugin keep what it knows about a team?**
The cold-start interview, the plugin's first-run conversation, records what it learns in `~/.claude/plugins/config/claude-for-legal/commercial-legal/CLAUDE.md`. Every other skill in the plugin reads that file before doing anything.

**Is that file a technical configuration?**
It is a plain-English document about the team. As the plugin's README puts it, "You edit the document, not a config file."

**How does a practice with many clients keep their work separate?**
The command `/commercial-legal:matter-workspace` manages matter workspaces, and its options are new, list, switch, close and none. Each client or matter is isolated so that context does not leak from one to another.

**Is that command meant for every user?**
No. Matter workspaces are for multi-client private practice only.

**How can a reader tell which citations to check?**
The README says that citations are tagged by source. The tag shows which citations came from a research tool and which ones need checking.

**How does the plugin treat privilege?**
According to the README, privilege markers are applied conservatively so that nothing waives by accident.

**Will it file, send or execute a document on its own?**
The README classes filing, sending and executing as consequential actions and says that they are gated behind explicit confirmation.